**I'm a maintainer on an MCP project. The public channel gets noisy, so can we keep a standing private channel for day-to-day dev work?**

No. On the Model Context Protocol (MCP) Contributor Discord, a private channel is a temporary incident room, not a place for routine development. A permanent back room for everyday work fails on both counts: it isn't temporary, and its purpose is routine. Private channels exist only for security incidents, people and Code of Conduct matters, and coordination that needs an immediate or focused response from a limited audience.

There is one allowance for lasting privacy: matters concerning an individual contributor may remain private. Day-to-day work belongs in your project's public channel.